Jonas freelances as a full-stack developer and looks after a client's monitoring on the side. Each small change means leaving his code, opening a browser and clicking through menus, and he would like to describe the change in a sentence instead.

With the Grafana (self-hosted) plugin, a Claude Code user can manage dashboards, datasources, alerting rules, incidents and on-call schedules directly from the editor. The work is done through natural language: Jonas can query Prometheus metrics and Loki logs, create and patch dashboards, manage contact points and deep-link to specific panels. The plugin does this by connecting Claude Code to a live Grafana instance through the official Grafana MCP server. It requires Docker and a service account token, and write operations need the Editor role.